**Q: I remember that prompt caching cut Hume AI's latency by 80%. Have I got that right?**

No, the 80% figure is for cost. Anthropic's Hume AI case study reports that prompt caching with Claude helped Hume reduce costs by 80% and decrease latency by 10% or more. The headline metrics at the top of the case study state the latency result simply as a 10% decrease, and the body text adds "or more." Both results are Hume's own, reported for a company that uses Claude to power EVI, its voice-to-voice AI platform, and the case study lists them as the technical benefits of the integration.